**What `claude_meetings` excludes**

The `claude_meetings` product value in the Claude API's beta Analytics API is meant for work that Claude Meetings runs for the organization. Other Claude Meetings usage is kept out of it. One example is Claude using a member's connectors in a meeting. Usage of that kind is reported as a member's own usage and does not appear under `claude_meetings`.